**Q: Checking my reading of the Zoom plugin: in-meeting apps, immersive layouts and shared state all go through the same Apps SDK skill?**

Yes. The `zoom-general` skill, part of the partner-built Zoom plugin in Anthropic's knowledge-work-plugins repository, lists `zoom-apps-sdk` for all three. In-Meeting Apps, which run inside Zoom meetings, use it together with `zoom-oauth`. Immersive Experiences, meaning custom video layouts with the Layers API, list `zoom-apps-sdk` by itself. Collaborative Apps, which provide real-time shared state in meetings, also list only `zoom-apps-sdk`. Each has a linked file: `use-cases/in-meeting-apps.md`, `use-cases/immersive-experiences.md` and `use-cases/collaborative-apps.md`.